**Work log: a web agency prepares a PHP site and a Ruby app for Claude in Microsoft Foundry**

**09:10.** Confirmed the basics needed before provisioning. The agency's Azure subscription is active, and I can open the Foundry portal at https://ai.azure.com/.

**09:25.** The third prerequisite is an Azure role-based access control (RBAC) role for the Foundry resource we create. Asked the administrator to plan on **Cognitive Services User**; **Foundry User** is another example of a suitable role.

**10:00.** Discussed the hosting option, which decides whether Anthropic's service runs inference on Azure or on Anthropic infrastructure. Neither app needs a model hosted only on Anthropic or a feature available only when hosted on Anthropic. We chose Hosted on Azure, the recommendation for most workloads. Had we needed Hosted on Anthropic, we would have been limited to Global Standard deployments.

**10:40.** PHP site. One Composer command brings in the Anthropic SDK together with Guzzle 7:

```bash
composer require "anthropic-ai/sdk" "guzzlehttp/guzzle:^7"
```

**11:05.** Ruby app:

```bash
bundle add anthropic
```

**11:20.** The Ruby app will authenticate with Microsoft Entra ID, which in Ruby means passing the client a token provider. We intend to use the documented provider, and it draws its tokens from the Azure CLI. Added "install the Azure CLI" to the setup notes for every machine that runs this app.

**11:45.** A teammate asked what to run if the planned C# back-office tool also calls Claude through Foundry. Sent over `dotnet add package Anthropic.Foundry`.